**Q: Someone asked me for `UpdateVault` on Claude Platform on AWS. Sounds harmless, since it only edits the vault itself. Anything I should know before approving?**

It reaches further than the vault record. In Claude Managed Agents, `UpdateVault` authorizes `POST /v1/vaults/{id}` and also every write to the credentials in the vault:

```text
POST   /v1/vaults/{id}/credentials
POST   /v1/vaults/{id}/credentials/{id}
POST   /v1/vaults/{id}/credentials/{id}/archive
DELETE /v1/vaults/{id}/credentials/{id}
```

Approving the request therefore lets that principal archive and delete credentials too. If the person only has to look, the IAM action to grant is `GetVault`, which covers `GET /v1/vaults/{id}/credentials` and `GET /v1/vaults/{id}/credentials/{id}`. `ListVaults` won't do for that, because it maps to `GET /v1/vaults` and doesn't cover listing credentials.